Common mistakes in estimating taxes and preparing 1099 forms, each shown next to a better alternative, are collected under the title "Good / Bad Patterns" in a reference file named gotchas.md. That file supports tax-season-organizer, a skill in the small-business plugin that Anthropic publishes in its anthropics/knowledge-work-plugins GitHub repository. Whatever the skill produces is not financial, tax, legal or HR advice: the plugin README asks the business owner, and a qualified professional where appropriate, to review outputs before using them.